**Platform by platform: a comparison of Claude fast mode**

Fast mode, which speeds up output generation on supported Claude models, is stable on four platforms. They differ in ways that affect both code and operations.

| Platform | Point to remember |
| --- | --- |
| Claude API | Set `speed: "fast"` on the Messages API request |
| Claude Models on Google Cloud (Anthropic managed) | Offers fast mode for Claude Opus 5.6 |
| Claude Models on Google Cloud (Google managed) | Offers fast mode for Claude Opus 5.6; Google Cloud manages rate limits and quotas |
| Microsoft Foundry | The deployment sets the speed; leave `speed` out |

Microsoft Foundry departs furthest from the usual pattern. There, fast mode has separate model IDs, each formed with a `-fast` ending: Claude Mythos 5.2 becomes `claude-mythos-5-2-fast`, Claude Opus 5.5 becomes `claude-opus-5-5-fast`, and Claude Fable 5.2 becomes `claude-fable-5-2-fast`. A fast request is one sent to a deployment of such a model. Sending `"fast"` to an ordinary `claude-opus-5-5` deployment produces an error, although Claude Opus 5.5 supports fast mode, because a deployment turns down any `speed` value that it does not itself support.

Rate limits call for attention as well. Fast mode traffic counts against a dedicated limit, kept apart from standard rate limits. Claude Opus 5.5 and Claude Opus 5.6 do not get one each: on platforms where both have fast mode, a single fast mode limit covers the pair.

The set of models with fast mode varies across these platforms. Before setting the speed, verify that the chosen model has fast mode on the target platform, and find out whether that model needs the `fast-mode-2026-02-01` beta header.